Download the files and message batch results that are needed, and delete those that must be erased, while the linked workspace still allows it. One irreversible action on Claude Platform leaves them undeleted yet takes away the ability to download or delete them. The same action detaches the workspace's bucket and halts requests, although the halt isn't always immediate. That action is archiving the workspace, which a platform does before deleting the user profile of an Enterprise Frontier Safeguards (EFS) customer.